**Claude Console session viewer: the August 2026 redesign**

The Claude Console's session viewer received a redesign on August 19, 2026, with three main parts. The first was a timeline minimap. The second was a transcript grouped by model request. The third was an Inspector panel, which covered session details and cost, raw events, per-tool statistics, mounted resources, and per-thread activity.